A developer building a museum audio-guide backend is about to sync her agent file to the Claude API for the first time, and her shell is sitting in a subfolder. The location matters.

The first run of `ant apply` (`ant` CLI 1.30.0 or later) writes `claude-lock.json`, the lockfile, into the directory the command is run from. She should change to the repository root first. The result looks like this:

```json
{
  "version": 1,
  "origin": {
    "base_url": "https://api.anthropic.com",
    "organization_id": "1b0c2a4d-6c1f-4f0e-9a57-2e8d1c3b4a5f",
    "workspace_id": "wrkspc_01JwQvzr7rXLA5AGx3HKfFUJ"
  },
  "resources": {
    "./agents/summarizer.md": {
      "kind": "agent",
      "id": "agent_011CYm1BLqPXpQRk5khsSXrs",
      "version": "1",
      "hash": "d23251c8d99b3613a64f3f8d87f5fad4",
      "stamp": "1"
    }
  }
}
```

`origin` says where the resources live, through `base_url`, `organization_id`, and `workspace_id`. The `resources` map uses each file's path as its key and records that resource's `kind`, `id`, `version`, `hash`, and `stamp`.